The data size guidelines of the build-dashboard skill, from Anthropic's Data Analyst plugin, treat large datasets in two tiers. For 10,000 to 100,000 rows, the data should be pre-aggregated server-side, and only the aggregated data should be embedded in the HTML file. For more than 100,000 rows, the guidelines judge the data not suitable for a client-side dashboard, one that runs in the browser, and recommend using a BI tool or paginating instead.